**Q: New admin here. One of our people built a really useful workspace in Claude with a bunch of reference files, and others want in. What is that thing, and what controls whether she can share it?**

What she built sounds like a project: a Claude workspace with its own context and files, which persist for everyone working in it. In Claude Enterprise, the projects sharing setting decides whether a project that one member builds can be shared with others in your organization, and how widely. Check that setting to see what she is allowed to do. Sharing a project with a group is in beta, so the granularity you see may differ from another organization's. Consider what the files contain as well, since sharing a project organization-wide can make sensitive data accessible.